**Does the refusal guidance apply on my cloud?**

A team that reaches Claude through Microsoft Foundry may wonder whether advice about declined requests is meant for it. Microsoft Foundry is listed as stable, and so is the Claude API itself. On the Amazon side, the stable entries are Amazon Bedrock, Amazon Bedrock (bedrock-runtime), and Claude Platform on AWS. Claude Models on Google Cloud is stable in both its Google managed and Anthropic managed forms. These seven entries are the supported platforms for refusals and fallback troubleshooting.